**The authorization server for a protected MCP server**

The authorization server is the party that authenticates users and issues access tokens for a Model Context Protocol (MCP) server that uses OAuth over HTTP. To fill this role, use an existing identity provider or authorization server product. Client registration, the step that gives an MCP client an accepted client ID, takes place between the client and the authorization server. The MCP server therefore needs no registration code.